**What's the path to Enterprise Frontier Safeguards for a company that has both a BAA and Legacy ZDR? Could it just confirm "no PHI" on its existing org?**

It should not make that confirmation. A company holding both a Business Associate Agreement (BAA) with Anthropic and a Legacy Zero Data Retention (ZDR) arrangement should use Enterprise Frontier Safeguards (EFS, in beta) in a new organization.

For the current organization, don't confirm that it is free of protected health information (PHI). That applies to both channels: the Verification Portal and your account team. For context, on Claude Platform, accepting the terms gives EFS access only to organizations that don't process PHI.